**Q: Twelve workspaces, one shared CI pipeline. Do I really need twelve Workload Identity Federation rules for the Claude API?**

One rule can cover them. Set the boolean `applies_to_all_workspaces` to `true`, and the rule is enabled in every workspace in your organization instead of a single named one:

```json
{
  "applies_to_all_workspaces": true
}
```

Creating a rule requires either this field or `workspace_id`, so with the flag set to `true` you can leave `workspace_id` off the rule.

The choice of workspace then happens at token exchange. When a rule is enabled for all workspaces, the `POST /v1/oauth/token` request must include `workspace_id` with the `wrkspc_...` ID of the workspace that the minted token should be scoped to.